**Get Google-Managed Project Data Controls**

Get Google-Managed Project Data Controls is an endpoint in the Claude API's beta Organization API. It uses the GET method and takes the number of a Google Cloud project as the `project_number` segment of its path:

```
GET /v1/organizations/providers/google/projects/{project_number}/data_controls
```

The response contains that project's encryption keys and storage buckets for Claude on Google Cloud's Agent Platform, and it reports the status of each region alongside them.